**Q: As I understand it, the Claude for Manufacturing intake skill checks whether we can build the part before it writes any questions for the customer. True?**

True. The `customer-inquiry-intake` skill tells Claude first to sort the gaps in an RFQ (request for quotation) into two separate registers, one for what was never stated and one for what was stated two different ways. Claude then checks manufacturability against what the plant can actually build, before anything is asked of the customer.

A hard disqualifier, such as a certification the plant does not hold, stops the sequence at that check. The inquiry stays open, and the estimator can override. Otherwise Claude drafts the questions back to the customer as a sendable email rather than a checklist.